One branch is all that Claude can push to by default during a run on GitHub: the branch on which it was set up. An open PR supplies its own branch for this purpose, while an issue or a closed PR results in a new one. Other branches are outside that default. The rule comes from Claude Code Action, maintained in anthropics/claude-code-action.